**What does a slash command that mixes an argument with interactive questions look like?**

The command-development skill in Anthropic's plugin-dev plugin (anthropics/claude-plugins-official) gives this example for Claude Code:

```markdown
---
argument-hint: [project-name]
allowed-tools: AskUserQuestion, Write
---

Setup for project: $1

Now gather additional configuration...

Use AskUserQuestion for options that require explanation.
```

In the frontmatter, `argument-hint: [project-name]` names the expected argument, and `allowed-tools` lists AskUserQuestion, the tool that shows the user multiple-choice questions, alongside Write. The body picks up the project name through the positional argument `$1`, then tells Claude to collect the remaining configuration by asking questions.